The browser on Priya's laptop remembers two Claude Console logins: one for her team's experimental Anthropic organization and one for the organization that runs the company's bike-share support assistant. She is about to link an Amazon S3 bucket and has not checked which login is active.

The active login matters here. With customer-owned storage, part of Enterprise Frontier Safeguards (EFS, in beta), a workspace's Sealed Safety Data is kept in a bucket in the customer's own cloud account. The IAM roles that give Anthropic access to that bucket accept only one Anthropic organization's ID: the organization whose workspaces will use the bucket.

Priya should first sign in to the organization that owns the bike-share workspaces. An Organization Admin there opens the Data retention page, selects **Organization** at the top, and connects the bucket under **Storage destinations**.